Before a planned refresh of a patent-research assistant, its developer wants to know which top-end Claude models are the newest and whether swapping one in could break working code.

On Claude Platform, Claude Fable 5.2 (`claude-fable-5-2`) is the latest Fable model, and Claude Opus 5.6 (`claude-opus-5-6`) is the latest Opus model. Each has documented breaking changes and feature support, so the developer reviews Anthropic's migration guides before moving existing code to either one. Adaptive thinking is always on in both. Organizations with a zero data retention (ZDR) arrangement should also check the model's data retention requirements first.

For the order of testing, the capability-first approach begins with Claude Opus 5.6. The assistant moves to Claude Fable 5.2, Anthropic's most capable model open to all customers, if evals at `xhigh` or `max` effort still fall short on demanding reasoning or long-horizon agentic work.